Rafael archives the text of documents from Claude projects and wants to confirm that his saved copies match the originals. His first comparison fails for every file. His script prints hashes in uppercase and encodes the text as UTF-16 before hashing.

The Claude API compliance endpoint `GET /v1/compliance/apps/projects/documents/{document_id}/metadata` returns a field called `md5`. It is the lowercase hex MD5 of the document content, computed on UTF-8 encoded text. The hash matches the `content` field returned by the sibling content endpoint, `GET /v1/compliance/apps/projects/documents/{document_id}`.

To get a valid comparison, Rafael takes the `content` value he saved, encodes it as UTF-8, computes its MD5 and formats the digest as lowercase hex. That string should equal the `md5` value in the metadata response for the same `document_id`.